**I accepted the EFS terms for our Claude Platform on AWS organization, but we still have no access. What could be missing?**

Check the PHI record. Access to Enterprise Frontier Safeguards (EFS, in beta) needs both accepted terms and a record at Anthropic that your organization doesn't process protected health information (PHI). If the Verification Portal asks about PHI, follow its prompts. If it never asks, request that your Anthropic account team add the record.

That record rules out HIPAA readiness for the organization. One group should not give this confirmation for its current organization: companies with both a Business Associate Agreement with Anthropic and Legacy Zero Data Retention should use EFS in a new organization.